Staff at a design agency sign in with Google, and the agency runs brand-copy agents on its own server. The developer plans to admit anyone whose address ends in the company domain.

Matching on `email` is unsafe for single sign-on on a self-hosted Claude Managed Agents server, because a personal account can have a company address. Google also uses one issuer URL for all its customers, so the `roles` entries are the only barrier against outsiders.

The issuer entry under `auth.issuers` has a `groups_claim` field, which names the token claim that the server reads as groups. With a provider that other organizations share, point it at a claim whose values only your own callers hold. Google's tokens have no groups, so use `sub`:

```yaml
groups_claim: sub
```

For GitHub Actions, a suitable claim is `repository_owner_id`. Each allowed value is then listed in quotes as a `group` under `roles`.